An admin on a Claude Team or Enterprise plan may want members to keep using a connector even when the identity provider has a problem. Claude handles this with a fallback: it first attempts the centrally provisioned connection and, if that fails, asks the user to sign in with their own account. To get this behavior, the admin leaves Browser sign-in on alongside Managed authorization for that connector. Managed authorization, the setting behind Enterprise-managed auth, always gets the first try when the two are enabled together.